**I figured policy-lookup just paraphrases the handbook and never shows the original wording. True?**

Not true; quoting is one of its steps. The policy-lookup skill in Anthropic's human-resources plugin gives Claude a five-step way to answer a policy question:

1. Search the knowledge base (written as the placeholder `~~knowledge base`) for the relevant policy document.
2. Provide a clear, plain-language answer.
3. Quote the specific policy language.
4. Note any exceptions or special cases.
5. Point to who to contact for edge cases.

The employee is therefore meant to see both the plain explanation and the policy's own words, followed by exceptions and a contact.